One private server, two audiences: a property management firm keeps maintenance tickets behind a Model Context Protocol (MCP) server on its internal network. Building managers want to ask about tickets in claude.ai, while a developer is writing a tenant-update agent with Managed Agents. The developer assumes that a single setup will serve both groups.

MCP tunnels, which give Claude a path to a private MCP server, are set up per product. The choice follows where the server will be used, and using it in both products means obtaining access and setting up a tunnel for each one.

For the managers, that is a Claude Enterprise tunnel, with access requested from the firm's Anthropic account team. For the agent, it is a separate Claude Platform tunnel, which is in research preview and needs its own access request. Both tunnels can lead to the same ticket server.